OpenTelemetry export, which sends traces of Messages API requests and Managed Agents sessions to your observability platform, has stable status on Claude Platform. It is supported on three platforms: the Claude API, Claude Platform on AWS, and Claude Models on Google Cloud (Anthropic managed). The status is stable on each of the three.